A model or MCP server that an organization meant to block can go unblocked by its deny list in Claude Code if that managed list is unreadable as a whole. Claude Code warns and discards a wholly invalid `deniedModels`, so that key blocks no models until corrected. It does the same with `deniedMcpServers`, since the alternative of denying all servers would catch ones the policy never mentioned. Smaller mistakes don't disable either list: one invalid server entry, or one non-string model entry, is removed and the remaining entries continue to be enforced.